**`resumption_token_unusable`: the endpoint as a cause**

`resumption_token_unusable` is one error a developer might see with Resumable Messages, the Claude API beta for continuing paused turns. One cause is an endpoint change: the turn paused in a Message Batch and the token went to `/v1/messages`, or it paused on `/v1/messages` and the token went into a batch. The failure is possible, not certain. The rule that avoids it is to resume a turn on the endpoint where it paused.